# A Semester with Claude for Law School Clinics: Timeline

This timeline arranges commands from Claude for Law School Clinics, a plugin in Anthropic's anthropics/claude-for-legal repository, by when a clinic uses them.

**Before any real client matter.** The clinic confirms four preconditions with its supervising attorney and the school's IT / ethics office: account tier and data policies, client consent and disclosure, handling of privileged material, and practice areas with heightened confidentiality. The cold-start interview (`/legal-clinic:cold-start-interview`) records these decisions as Part 0, ahead of all other configuration.

**One-time setup.** In `/cold-start-interview`, the professor sets practice areas, jurisdiction and supervision style, and uploads the handbook or rules. To tune skills for a single practice area, the professor uses `/build-guide`, which authors a guide with intake questions, a pedagogy posture (assist / guide / teach), review gates and cross-plugin checks. It does not replace the cold-start interview.

**Start of semester.** Students run `/ramp` for onboarding: clinic procedures, a tool walkthrough and practice exercises. The professor's orientation is still needed.

**During the semester.** The `/deadlines` command tracks dates in a cross-case rollup, warns at 14, 7, 3 and 1 days, and flags overdue items. Students calculate each deadline themselves per local rules, because the command doesn't derive one from a triggering event. If formal review is enabled, which is one of three supervision models, the professor opens the optional `/supervisor-review-queue` to see waiting work and approve, edit or return it.

**End of semester.** The `/semester-handoff` command produces per-case handoff memos for the next cohort. It closes no cases. A case that closes at semester end gets a final `/status internal` memo and is marked closed in the handoff document.